Someone who has no folder plan in mind for a messy Google Drive can leave the structure to Claude, which bases one on what is stored there. Someone with a plan can spell it out instead. Both approaches work with the Claude in Chrome browser extension. Existing folders that should stay intact, and a favored way of naming things, belong in the prompt itself.